**The `/webhook` handler in the Zoom plugin's meeting-lifecycle example**

`app.post('/webhook', express.json(), ...)` is the Express.js endpoint that receives Zoom events in the partner-built Zoom plugin (anthropics/knowledge-work-plugins). It takes `event` and `payload` from `req.body` and switches on the event name. Events without a case are logged by the default branch. Whichever branch runs, the handler acknowledges receipt with `res.status(200).send()`. Abridged to one case, it reads:

```javascript
app.post('/webhook', express.json(), (req, res) => {
  const { event, payload } = req.body;

  switch (event) {
    case 'meeting.started':
      console.log(`Meeting started: ${payload.object.topic}`);
      break;

    default:
      console.log(`Unhandled event: ${event}`);
  }

  res.status(200).send();
});
```